Four questions help to diagnose a refused message in a Claude Managed Agents (beta) session that has async tools. Did the request include `user.interrupt` or `user.define_outcome` while the session was at `requires_action`? Has the budget been reached? Does the workspace disallow the session's inference geography? Each of those gives a 400. Was the credential one that Anthropic issued to the agent's environment or limited to a single session? That gives a 403 or a 400. These are examples of cases in which the API can reject a `user.message` event, and others may exist.